A fitness-coaching service on Claude Platform on AWS wants its agent to recall each member's training history. Session creation is rejected every time that saved history is attached to a session on the sandbox the service hosts itself. A colleague suggests trying Google Cloud.

The history is held in a memory store, a `memory_store` resource in Claude Managed Agents. On Claude Platform on AWS, memory stores cannot be attached to sessions on `self_hosted` environments, and the refusal comes at session create. Switching to Claude Models on Google Cloud (Anthropic managed) changes nothing, as memory stores aren't supported on self-hosted sessions there either.

On both platforms, `cloud` environments, where Anthropic runs the container, attach memory stores as usual and mount them at `/mnt/memory/<name>/`. To keep the training history in a memory store on either platform, the service should point those sessions at a `cloud` environment.